**Locating instructions meant for older models**

Finding instructions that were written for older models is one of the jobs that Anthropic's single-agent-loop-kit repository delegates to an outside command. The kit helps a team consolidate a multi-agent system (a router or orchestrator in front of specialist subagents) into a single loop that loads skills and tools on demand. Its `single-agent-loop` skill names `/claude-api prompt-audit` as the command that locates such instructions.